# Questions and answers: contents and loading rules of Dx Xaf

**Which skills does the Dx Xaf listing name?**
Dx Xaf is a Claude marketplace plugin for DevExpress XAF (eXpressApp Framework). Among the skills it lists are `devexpress-xaf-controllers`, `devexpress-xaf-business-model`, `devexpress-xaf-business-logic`, `devexpress-xaf-business-logic-xpo`, `devexpress-xaf-application-model` and `devexpress-xaf-appearance`.

**What is Dxdocs?**
Dxdocs is an item included with Dx Xaf, and the address it connects to is `api.devexpress.com`.

**Is any skill supposed to be loaded ahead of other work?**
Yes. The description of `devexpress-xaf-application-model` says: "Load it first, before reading or editing any .xafml file". The rule applies to reading such a file as well as to changing it.

**What are those files?**
They are the XAF Application Model, which the Model Editor edits. The skill names `Model.DesignedDiffs.xafml` and `Model.xafml`, and it serves both to change the Application Model and to explain it.

**Does any skill depend on the project's ORM?**
`devexpress-xaf-business-logic-xpo` does. ORM stands for object-relational mapper, and this skill is to be loaded when the XPO ORM is detected. It sits under `devexpress-xaf-business-logic` as a sub-skill.

**What does the XPO sub-skill contain?**
It holds business logic and CRUD (create, read, update, delete) patterns for XAF applications that are particular to XPO. `UnitOfWork`, `Session`, `XPCollection` and `XPQuery` are among the types it covers.